**Aren't "not sending a field" and "sending it as null" the same thing once it's JSON? I've been treating them as interchangeable.**

They produce different requests, and the Anthropic Go SDK gives you separate ways to write them. A field tagged `omitzero` that holds its zero value is left out, so the key never appears. In an illustrative request struct, `Origin: anthropic.Origin{}` counts as omitted. Sending `null` has to be explicit, and the function depends on the field's type:

```go
p.Name = param.Null[string]()       // null in place of an optional string
p.Point = param.NullStruct[Point]() // null in place of a struct
```

Use `param.Null[T]()` for `param.Opt[T]` fields, the type of most optional primitives, and `param.NullStruct[T]()` for struct fields.